**Testing an unmarked listing from a second organization**

An organization other than the listing's owner needs Anthropic to switch on Enterprise Managed Auth before auto-connect can be tested at the URL of a published listing that isn't marked yet. It must be a Claude Team or Enterprise organization without the directory version of the connector, and it adds that URL as a custom connector. Three details go in the request: the listing name, whether the product needs a tenant ID, and the **Organization ID** from **Organization settings > Organization and access**. The request is emailed to `mcp-review@anthropic.com`.